A platform engineer at a camping-gear rental site cleaned up her laptop and lost the Terraform state for the bucket that holds Claude safety data. The bucket from her earlier apply still exists in the company's AWS account, and she assumes that she needs a new name.

She doesn't. In customer-owned storage setup on Amazon S3 for Enterprise Frontier Safeguards (EFS, in beta), a bucket left in your own AWS account by an earlier apply keeps its name. Either restore the folder's state or run `terraform import`.

A related mishap has an even simpler fix: when the first apply fails partway, running the same apply again creates what's missing. Re-applying doesn't help when a different AWS account already has a bucket with that name, which requires a new storage destination with another bucket name.